The Claude model family is Anthropic's lineup of AI models. As described in the company's July 24, 2026 article "Claude models explained: choosing the best model for your use case," the family consists of Fable, Opus, Sonnet and Haiku. Each of the four balances intelligence, speed and cost differently, and Anthropic says that choosing well means matching the model to the job.